Before installing anything, freelance data analyst Keiko likes to know what comes in the package. She keeps agent instructions in more than one place: a CLAUDE.md in a client project, a local variant beside it, and a user-level one. Her question is whether a single tool can tidy all three.

The "What's included" list for the MSApps Agents MD Optimizer plugin in the Claude marketplace shows one item, a skill named agents-md-optimizer. Its description says the skill audits bloated agent-instruction files and rewrites them lean, and it names CLAUDE.md, AGENTS.md, "and their local/user-level variants" as its targets. Keiko's three files all fall within that scope. The same skill can also author a new instruction file from scratch, following the 200-line "recipe book" principle, if a later project starts without one.